**Server-side fallback: the ten supported model IDs**

Server-side fallback, the Claude Messages API beta (`server-side-fallback-2026-07-01`) that reruns a refused request on another model, lists ten supported models:

| Family | Model IDs |
|---|---|
| Opus | `claude-opus-5-6`, `claude-opus-5-5`, `claude-opus-5` |
| Sonnet | `claude-sonnet-5-6`, `claude-sonnet-5-5` |
| Fable | `claude-fable-5-2`, `claude-fable-5-1`, `claude-fable-5` |
| Mythos | `claude-mythos-5-2`, `claude-mythos-5-1` |

Client-side fallback, where the SDK performs the retry, is the option for a model outside this set.